Gaps in test coverage don't block a parity check in the Claude Code Migration Kit. For a behavior the old code plainly has but nobody tested, a handful of real-world scenarios in a small harness, diffed against the original, is considered sufficient. Behaviors already covered by portable tests, meaning tests both implementations can answer from outside, become assertions with identical inputs and identical expected outputs, run through the external interface and compared by mechanical diff. Both moves belong to the rewrite step of `prompts/00b-judge-setup.md`.